**Q: A colleague told me Anthropic suggests trying one agent before building several. Did they have that right, and what's the real difference between the two setups?**

Your colleague had it right. Anthropic's article "Building multi-agent systems: When and how to use them" (January 23, 2026) makes the case for starting with a single agent, on the grounds that a well-designed single agent with appropriate tools can accomplish far more than many developers expect. As for the difference, a single-agent system runs one LLM in one context window with all the tools. A multi-agent system splits the work across several agents with separate contexts. According to Anthropic, the split adds capacity but costs more tokens and more coordination.